Which tasks should AI handle, how should cases be escalated effectively, and where does human expertise add the most value? Those three questions define one support company's focus, as its co-founder described it in an Anthropic case study. His reasoning was that the key insight is transforming how humans work, not replacing them, and he observed that even leading AI companies keep human agents for their own support. The co-founder is John Wang of Assembled, which builds Assembled Assist on Claude.